**Q: I figured a science lesson would go through the Knowledge Graph's progression and learning-component lookups when Claude differentiates it. Is that how the `k12-lesson-differentiation` skill works?**

It isn't. Anthropic's `k12-lesson-differentiation` skill notes that two Learning Commons Knowledge Graph tools, `find_learning_components_from_standard` and `find_standards_progression_from_standard`, return no data for science standards, and it tells Claude not to call them. The science sequence lists three available tools instead. `find_standard_statement` resolves the standard, `find_curriculum_lessons` locates the lesson in the graph, and `find_materials_for_lesson` retrieves that lesson's materials. This sequence applies only when the Knowledge Graph connector is available.